**Keys in the Standard profile**

The Standard security profile for Claude Desktop on third-party (3P) is an example configuration with four keys:

| Key | Value |
| - | - |
| `deploymentOrganizationUuid` | `<your-org-uuid>` |
| `autoUpdaterEnforcementHours` | `24` |
| `isDesktopExtensionSignatureRequired` | `true` |
| `otlpEndpoint` | `<your-collector>` |

The two placeholders stand for the organization's UUID and the organization's collector. Because the profile is a starting point rather than a preset, the administrator adjusts it and adds the inference-provider keys for their cloud.